**Blocked on 1M context with allowance to spare**

A Claude Code request can be refused while both the session allowance and the weekly allowance have room. One cause is entitlement: some plans include the 1M-token extended context window directly, while others provide it only through usage credits. If a request needs that window on a plan of the second kind, the check fails regardless of remaining quota, and Claude Code prints `API Error: Usage credits required for 1M context`.